Cutting around hard passages, swapping in summaries for originals and pre-explaining are all ruled out for high school ELA lessons, where students get full texts at full difficulty. Their analysis has to reach the how and the why, looking at a text's effect on a particular audience in a particular rhetorical context. By eleventh grade a counterclaim is expected, and audience, purpose and context all receive attention in rhetorical analysis. These are the grades 9–12 non-negotiables in Anthropic's `k12-lesson-plan-creation` skill.